A newsroom's fact-checking agent is being ported from direct Claude API calls to Claude Managed Agents (CMA) sessions. The migration checklist has two open items: carry over the cap on how often the second model is consulted, and reuse the parser that extracts its advice from each response.

Neither transfers as written. The CMA advisor, enabled with `{"type": "enabled", "model": ...}` as the `advisor` member of the agent's `multiagent` block, differs from the Claude API advisor tool (beta `advisor-tool-2026-03-01`) in two further ways:

| | Claude API advisor tool | CMA advisor |
|---|---|---|
| `max_uses`, `max_tokens`, `caching` | Tool options | Not offered |
| Advice arrives as | `advisor_tool_result` blocks | Thread events on the session's event stream |

The team should drop those three options from the CMA configuration and rewrite the parser to read thread events from the session's event stream.